**How to run a pilot of Claude Desktop with Claude for Government**

A pilot on one representative device shows whether Claude Desktop works in your environment before you roll it out widely. The single-machine method described here also serves for a small group of devices.

1. **Check the test account.** Claude Desktop uses the same accounts as the Claude for Government portal. Ask your tenant administrators to confirm that a routing rule covers your account, so that it can sign in, and that its seat tier has at least one model enabled. Repeat the check for every other user who will get the app.
2. **Open the browser's path to sign-in.** Users sign in through their default browser rather than inside the app. That browser must reach three places: the Claude for Government host, the Claude for Government sign-in service, and your agency's identity provider. The sign-in service is a separate host, which your Anthropic representative provides.
3. **Install and point the app.** As an administrator, install Claude Desktop, open its built-in configuration window and enter the bootstrap address, which tells the app where to reach Claude for Government. It has this form, and the full path is required:

   ```text
   https://<claude-for-government-host>/gateway-api/user/bootstrap
   ```

4. **Test through the proxy.** Claude Desktop can send its traffic through your network's proxy server. If that proxy inspects TLS, validate three things on the pilot device before rollout: signing in, sending a message, and a shell command that Claude runs.

A device configured by hand in this way still lets its user sign in to claude.ai.